While students type in an essay feedback site, a small meter should show how large their submission is for Claude. The developer approximates it from character counts, fearing that asking the API so often would cost money.

Token counting on the Claude API is free to use, so `client.messages.count_tokens` in the Python SDK can drive the meter. The constraint is volume: requests per minute (RPM) are limited according to usage tier.

| Usage tier | RPM |
| --- | --- |
| Start | 5,000 |
| Build | 10,000 |
| Scale | 20,000 |

On the Start tier, 500 students each refreshing the meter ten times a minute would reach the 5,000 RPM limit, so the site should refresh less often than that at such load. Higher limits can be requested when a tier's allowance is too small. Each `input_tokens` result is an estimate.